**How to test tool declarations before switching an agent from Claude Opus 5.5 to Claude Opus 5.6**

Tool declarations that Claude Opus 5.5 accepts can draw a 400 error from Claude Opus 5.6. These steps cover MCP server names in Messages API requests that use the MCP connector, followed by computer use on Amazon Bedrock.

1. **List the MCP server names.** Names like `example-mcp`, which are short and use only ASCII letters, digits, hyphens, and underscores, are fine. Set aside the others. `localhost:8080`, with its colon, is one that Claude Opus 5.6 refuses.
2. **Probe the names you set aside.** Send Claude Opus 5.6 a test request for each. A failure comes back as a 400 error that states the naming rules.
3. **Rename for new conversations.** Change the name in both `mcp_servers` and `tools`. The first field is `mcpServers` in the Java and PHP SDKs, `McpServers` in C#, and `MCPServers` in Go. The second is `Tools` in C# and Go.
4. **Check computer use if you run on Amazon Bedrock.** There, Claude Opus 5.5 and Claude Sonnet 5.5 accept `computer_20251124`, while Claude Opus 5.6 rejects it with a 400 error. Declare the toolset in its place, and stop sending the earlier version's beta header. The entry in Python is:

```python
tools=[{"type": "computer_toolset_20260801"}]
```

5. **Update the computer use agent loop.** With the toolset, Claude Opus 5.6 can send several actions in one turn, so process every `tool_use` block. Take the action from each block's `name`, and echo its `toolset_name` on the matching result.